An executive wants a summary of key updates across the business. A project lead asks why customers pick competitors. An employee needs to know how to submit an expense report, a new hire wonders who to talk to about a topic, and a manager gathers discussions and documents on someone's Q3 projects. These requests represent executive briefings, project research, policy and process questions, onboarding and performance reviews, the uses for which Claude's enterprise search on Team and Enterprise plans is especially well suited.